# How to Write a Setup Command That Creates Plugin Settings

A Claude Code plugin can offer a command that creates the user's settings file. These instructions follow the plugin-settings skill in the plugin-dev plugin (anthropics/claude-plugins-official), where a settings file is a markdown file that starts with YAML frontmatter, the structured fields between `---` markers.

**Choose the file name.** Follow the format `.claude/plugin-name.local.md` and match the plugin's name exactly, so that a plugin called `my-plugin` writes `.claude/my-plugin.local.md`. Keep the `.local.md` suffix, which marks a user-local file. The skill warns that a plain `.md` without `.local` might be committed, and it also warns against inconsistent naming and any directory other than `.claude/`.

**Give the command five steps.**

1. Ask the user for configuration preferences.
2. Create `.claude/my-plugin.local.md` with YAML frontmatter.
3. Set appropriate values based on the user's input.
4. Inform the user that the settings are saved.
5. Remind the user to restart Claude Code so that hooks recognize the changes.

**Sanitize what the user typed.** Escape double quotes before the text is written as a quoted frontmatter value. Here `USER_INPUT` holds the answer and `STATE_FILE` holds the settings path:

```bash
# Escape quotes in user input
SAFE_VALUE=$(echo "$USER_INPUT" | sed 's/"/\\"/g')

# Write to file
cat > "$STATE_FILE" <<EOF
---
user_setting: "$SAFE_VALUE"
---
EOF
```

**Restrict access.** The skill says that settings files should be readable by the user only (`chmod 600`), kept out of git commits, and not shared between users.

**Keep the restart reminder.** Step 5 reflects a rule that the skill marks as important: settings changes require a Claude Code restart, and hooks cannot be hot-swapped within a session. The user exits Claude Code and starts it again with `claude` or `cc`, and the new settings are then loaded.